**Apart from the tool definition, what else gets billed when Claude uses the computer use tool, and how do I find the real numbers?**

Computer use follows standard tool use pricing. On top of the definition overhead, budget for these:

- **Images:** screenshots and zoom images that you return in tool results are billed as image input.
- **Results:** the tool execution results you send back to Claude consume tokens.
- **Other tools:** bash or text editor tools used alongside computer use carry their own token costs.

You have two ways to get numbers. Before sending a request, the token counting endpoint gives you an estimate. Afterward, `usage` in the response reports the exact count for that request.